A workforce planner at a utility's call center is drafting next year's staffing model. She wonders what share of incoming calls another company managed to take off its live agents' hands once callers could help themselves.

One published figure comes from the Claude customer case study on Humach, a customer experience solutions provider that uses Claude in Amazon Bedrock. According to the case study, Humach automated about 20% of calls. The mechanism was customer adoption of AI-powered self-service options built on Claude, meaning that customers chose to use those options. The planner may see the same result worded differently in the case study's list of outcomes, where it appears as a "20% increase in customer support call automation." The body text is the place that says "about 20% of calls," so she should keep the word "about" when she cites it.